Ten per typed message and five at the same time are the caps on extra sessions that a Claude-started session may launch for its task without asking the user. These numbers apply to local Code sessions in Claude Desktop and date from v5.11492.0, released 2026-11-12. The launch also has to pass the check made by the permission mode that this behavior belongs to, Auto mode.